Forced tool use is a Claude API behavior in which Claude calls a tool even if it could have answered directly. The `tool_choice` parameter turns it on through either of two types. With `tool`, you name the tool to call. With `any`, Claude picks which of the tools to call.

```json
{"type": "tool", "name": "get_weather"}
```

```json
{"type": "any"}
```

Not every model accepts these types: Claude Opus 5 does, while Claude Opus 5.6, for example, returns a 400 error.